**Q: Is there a report showing which outside apps my team logged in to with their Claude accounts? I'd like to pull it before our next access cleanup.**

Owners don't get that view. On Claude Team and Enterprise plans, owners don't see a list of the apps users have signed in to with their Claude accounts. Signing in to other apps with Claude is in beta, and each link belongs to the individual user rather than to the organization. This matters for cleanup, because removing someone from your Claude organization neither unlinks those apps nor closes their accounts there. You have to remove the person from each app, and Claude won't supply owners with the list of which apps those are.